Halfway through a refactor, a freelance web developer realizes that the last several edits from her coding agent went wrong. She wants the earlier files back, but she would like to keep the discussion that led up to them.

Anthropic's Zero Trust for AI Agents guide, in its phase on safeguarding agent memory, notes that checkpoints capture the state before each edit. They enable rollback to known-good states through the rewind feature, reached by pressing Esc+Esc or by entering this command:

```
/rewind
```

Rewind can restore code changes, conversation state, or both independently. The developer can therefore roll back only the code and leave the conversation as it stands. Had the conversation been the corrupted part, she could restore that alone, or restore the two together. The guide points to the checkpointing documentation for more information.